**Q: Reading a Claude Tag Bundle's repositories hides some access, like personal-account repos. So if I read the lists and write them back, I'll wipe out that hidden access, won't I?**

No. Update Bundle Repositories (`POST /v1/organizations/claude_tag/bundles/{bundle_id}/repositories`) in the Claude Tag beta API leaves as it is any access that a read does not return. A read of a Bundle, the set of grants attached to Slack channels or workspaces, omits access to a personal account's repositories and access that Claude's GitHub App cannot use now.

There is one exception. Adding an `owner/*` entry removes access to a repository that Claude's GitHub App no longer reaches in that GitHub organization.